**After Entra sends the IDs: finishing Microsoft 365 setup in Claude for Government**

With a tenant ID and client ID in hand from Microsoft Entra, a Claude for Government administrator still has to tell the portal about them, confirm the right cloud, and line up permissions. Only a Microsoft tenant in GCC High or DoD is a reason to move Azure cloud off Commercial. The Access setting must agree with what Entra approved. All of this happens on Config: open Integrations, expand Microsoft 365, enter both IDs, and save the Microsoft 365 connector.